Combining a 10x dataset with a Smart-seq2 dataset means integrating across two technologies. Merging data from separate studies, or building an integration at atlas scale, are two further cases that get the same advice in Anthropic's bio-research plugin. For all three, the plugin's scvi-tools skill, in its reference file `batch_correction_sysvi.md`, recommends sysVI (System Variational Inference) over standard scVI.